"Where do I switch the beta on?" asks a Go developer at a genealogy site that turns family records into written histories in bulk. She has looked through her existing batch creation call on `client.Messages.Batches` and is unsure where the beta's name belongs.

In the Claude Go SDK, a Message Batches API job that needs a beta feature is created through `client.Beta.Messages.Batches`. Its parameters are an `anthropic.BetaMessageBatchNewParams`, and that struct carries a `Betas` field of type `[]anthropic.AnthropicBeta`. Each beta name goes in the slice:

```go
params := anthropic.BetaMessageBatchNewParams{
    Betas: []anthropic.AnthropicBeta{"output-300k-2026-03-24"},
    // the batch's requests go here
}
```

The beta in this example lifts the `max_tokens` cap to 300,000 for batches on supported models. It does not cover Claude Opus 5.6 or Claude Sonnet 5.6. Her requests also change type, to `BetaMessageBatchNewParamsRequest`.